A marketing lead named Tomás keeps a campaign-brief template in a notes file and pastes it into Claude wherever he happens to be working. He wants one packaged version that follows him across chat, Cowork, and Claude Code.

A Claude plugin containing skills and commands fits, because both component types load on all three surfaces. A skill lives at `skills/<name>/SKILL.md` and loads in chat, Cowork, and Claude Code alike. A command lives in `commands/*.md` and loads everywhere too, though it is triggered differently. In Cowork, which means tasks in the Claude desktop app, Tomás runs it by typing `/plugin-name:command`. In chat, on claude.ai, the desktop app, or the mobile apps, the command loads as a skill, and Claude applies it when it fits the conversation.